**If we turn off Member analytics, will people lose sight of their spend limit? I'd like them to still know where they stand.**

They keep that. In a Claude Enterprise organization on usage-based billing, switching off Member analytics leaves three things on each user's Settings > Usage page: their spend this month, any spend limits, and the devices signed in to their account.

What goes away is the detail. Users stop seeing the hourly view of when they used Claude, the comparison with last week, and their daily spend. The breakdowns of which products, models, and skills they use are removed too. The change applies across the whole organization.